Enterprise configuration for Claude Desktop is how administrators adjust the app's settings in a managed macOS deployment on Team or Enterprise plans. The settings it covers include auto-updates, extensions and MCP (Model Context Protocol) servers. These three are examples of configurable settings rather than a complete list. Auto-updates, for instance, are on unless enterprise policies disable them.